Reviewing a pull request at an auction house, a senior engineer sees that Claude API access for the lot-description worker on Cloud Run is granted to any Google token showing one service account address. The author argues that the address is readable and identifies the worker well enough.

For Workload Identity Federation, Anthropic's federation rule (the conditions a token must meet) should match `sub` together with `email`. An address can come back: someone may delete the Google service account and later create another under the same email. The `sub` claim carries the account's numeric unique ID, which Google never reuses, so pinning it protects the rule from that replacement account.

```json
"match": {
  "audience": "https://api.anthropic.com",
  "claims": {
    "sub": "104892101234567890123",
    "email": "inference-worker@my-project.iam.gserviceaccount.com"
  }
}
```

Match `sub` exactly, and never use `subject_prefix` for Google tokens.